**Events in my Zoom Meeting SDK Web app behave randomly. A teammate thinks the problem is how we attach and remove listeners. Is that plausible?**

Your teammate's guess matches the Zoom plugin's diagnosis. In the fast decision tree of the Meeting SDK Web preflight runbook, which ships with the partner-built Zoom plugin for Claude, random event behavior points to listeners that were attached multiple times or detached too early. Check both directions: whether the same listener gets registered more than once, and whether one is removed while it is still needed. Elsewhere the runbook places handler registration at SDK initialization and listener removal at component or app teardown.